An Owner who looks in Organization settings > Artifacts for a departed colleague's shared Claude artifact may not find it under Published artifacts. Some artifacts are never listed there, can't be handed over to another person, and can be unshared by nobody but their creator. Two workarounds exist: bring the creator back under the same email address to unshare it, or, on Enterprise plans only, use the Compliance API to delete permanently the chat where it was made. Artifacts of this kind are legacy artifacts.